How much of an organization's Claude API input was cached, and how much was not? How many tokens went to cache creation or to output, and how much were server-side tools such as web search used? A Claude Console organization can answer all of these from one report. Both token tracking and server tool usage come from `/v1/organizations/usage_report/messages` in the legacy Usage and Cost API.